**My fastest Claude API configuration turned on fast mode and lowered effort. Those are settings, not "changes", so they skip the removal check, correct?**

No, they are tested as well. The removal check in a measured latency search (many changes weighed on an eval) takes each kept change out of a chosen result once to see what it contributes. Any of model, effort, thinking or fast mode that differs from the baseline, your current setup, counts as a kept change.

Removing such a setting means putting it back to the baseline's value. In your case that is one test with fast mode as the baseline had it, and another with effort as the baseline had it. Caching gets no exemption either: it is removed once like any other kept change.